An engineer wiring an agent to a shipping company's internal route planner worries that a forwarded request could be steered to arbitrary hosts. He is about to write his own address filter in front of the forwarding component.

The proxy in MCP tunnels on Claude Platform, which are in research preview, already restricts destinations. For protection against server-side request forgery (SSRF), the proxy by default only dials addresses in the RFC1918 private ranges:

- `10.0.0.0/8`
- `172.16.0.0/12`
- `192.168.0.0/16`

If the route planner's MCP server, called the upstream, resolves inside one of these ranges, it passes the default check with no extra setting. A hostname that resolves outside them makes the proxy log `IP validation failed: <ip> is not a private address`. To use a different set of destinations, he can set `upstream.allowed_ips` in the proxy config, which replaces the default list instead of adding to it.